# How to Send a First Message to Claude Platform on AWS from Python or TypeScript

Claude Platform on AWS is Anthropic-operated access to the Claude API through AWS infrastructure. Getting started takes an install, two configuration values and a dedicated client class.

**1. Install the SDK.** Python uses the `aws` extra of the `anthropic` package, and TypeScript has its own package.

```bash
pip install -U "anthropic[aws]"        # Python
npm install @anthropic-ai/aws-sdk      # TypeScript
```

**2. Set the region and workspace.** Put the AWS region in `AWS_REGION` and the Claude workspace ID in `ANTHROPIC_AWS_WORKSPACE_ID`. Both are required, and neither has a default.

**3. Construct the client and call it.** In Python the class is `AnthropicAWS`, which picks up both values from the environment when it is given no arguments:

```python
from anthropic import AnthropicAWS

client = AnthropicAWS()
client.messages.create(
    model="claude-opus-5-6",
    max_tokens=1024,
    messages=[{"role": "user", "content": "Hello"}],
)
```

TypeScript spells the name differently, as `AnthropicAws`, and it is the package's default export:

```typescript
import AnthropicAws from "@anthropic-ai/aws-sdk";

const client = new AnthropicAws();
```

**4. Carry on as with the regular client.** Once built, the object behaves exactly as `Anthropic()` does. Calls such as `client.messages.create(...)` and the beta methods under `client.beta.sessions.*` are written the same way. The model string stays bare, as `claude-opus-5-6` is in the Python example, with no provider prefix.